**The Claude Docs connector and artifact templates**

The Claude Docs connector is a claude.ai connector that Claude Code's `/mcp` command lists as `claude.ai Claude Docs` when it's connected. Claude uses it to write the content of two artifact templates, Docs and Sheets, so both require it in Claude Code. If you turned the connector off, turn it back on before starting either template. On Team and Enterprise plans, the organization must also have the template turned on.